`Bad packet length` or `Cannot execute command-line and remote command.` can appear while you test a container entry for Claude Desktop whose `ProxyCommand` first runs `ssh` to the machine hosting the container. The cause is in that machine's own `~/.ssh/config` entry, which still sets `RequestTTY` or `RemoteCommand`. Delete both settings. Expect a plain `ssh` login to that machine to give you its own shell afterward, and no longer a shell in the container.